**Q: If I write my own definition of success into my question for the Clinical Trial Forecast skill, the extraction prompt keeps it out of what the claim checkers get, right?**

Right. The claim-extraction prompt of Anthropic's Clinical Trial Forecast skill treats as confidential anything that comes only from the person's request in `question.md` or from the background they supplied in `intake/`. It names a bar, a threshold, a definition of success and any other figure the request set. Claude is told to keep such material out of `public_claim` and `public_context`, the restated versions of each claim written for checkers that work from public sources and never see the report. Public facts, the trial and the drug keep their exact names and numbers.